A wedding photographer sees a Claude subscription charge on his statement but can't remember which of his email addresses he signed up with. He wants either to get back in or to stop paying. For paid subscribers who have trouble accessing their account, Anthropic's support team can help locate login information, process subscription cancellations and check refund eligibility.

He reaches the team without signing in: he clicks the message icon in the lower right corner of the Claude Help Center, starts a conversation, and selects "I can't login." To assist with any of these tasks, the team needs to validate details about his account and the payment method used, so he should have those details ready. On refunds, the team checks whether he is eligible.